A roof inspector is mid-report when her drone-survey assistant, built on Claude Mythos 5.2, stops answering. The app had reworded an earlier message, and the developer needs the session working again before she leaves the site.

The logged 400 says a thinking block (reasoning the model returned earlier) is "bound to a different conversation", which is the Claude API's history-editing check. Two recoveries work immediately.

The first is to strip the named thinking block and every later one, then retry once. If the history holds `role: "system"` messages or two same-role messages in a row, strip every thinking block.

The second is to resend with a beta header and a setting:

```
anthropic-beta: thinking-binding-controls-2026-08-01
thinking.block_binding.prefix_mismatch_behavior: "drop_block"
```

That beta is available on the Claude API, Claude Platform on AWS, Bedrock and Vertex; Foundry is unconfirmed. Whichever route rescues the report, the developer should then fix the harness so it stops changing history.